**Which beta header covers agent memory on your own infrastructure?**

A developer who runs agent sessions in self-hosted sandboxes and wants those sessions to attach memory stores is using a capability that the Claude API offers in beta. The capability belongs to Claude Managed Agents, so the header value carries that product's name followed by a date: `managed-agents-2026-04-01`.